**Reaching several regions or a private endpoint**

To spread Claude apps gateway traffic over more than one Amazon Bedrock region, define a separate upstream for each, give each a distinct `name:`, and set its own `region:`. If a region is outside the US or is AWS GovCloud (US), add a `models:` block as well.

```yaml
  - name: bedrock-od
    provider: bedrock
    region: us-west-2
    auth: {}
```

For requests that should go through a VPC endpoint or a FIPS endpoint, put that endpoint's URL in the upstream's `base_url:` setting.